Anthropic Sandbox Runtime (srt) on Windows (alpha) sets no `no_proxy` variable while loopback is closed, which is the default. `no_proxy` is the proxy variable that lets clients connect to listed hosts directly. Without it, HTTP clients inside the sandbox send `localhost` requests to the sandbox's proxy just as they send any other request, and the domain allowlist decides whether those requests go through.